**Q: Ample Computer is listed on claude.com, so Anthropic has confirmed its tools work properly and will stay the same, yes?**

No. The page for Ample Computer, a website and app hosting plugin in the Claude marketplace, carries a warning that says otherwise: "Only use plugins from developers you trust. Anthropic does not control which tools developers make available and cannot verify that they will work as intended or that they won’t change." In practice, the developer decides which tools Ample Computer offers, and Anthropic can't verify how those tools will behave or whether they will stay as they are. The page's advice is to use the plugin only if you trust its developer.